The `thinking` configuration of a Claude API request can make a mid-conversation model switch fail when the target Claude model rejects it. The response is a 400 from request validation, and its text names the field. This is not a binding failure, meaning it does not come from the preserved-thinking checks on replayed thinking blocks. To fix it, keep the same `messages` and use a `thinking` setting and message shapes that each model in the route accepts.